Giving Claude all the tools of a connected MCP server takes three steps with the Go SDK's beta tool runner for the Claude API. List the tools from the open session with `for mcpTool, err := range session.Tools(ctx, nil)`, convert each one, and collect the results in a `[]anthropic.BetaTool`. That slice, with your request `params`, creates the runner:

```go
runner := client.Beta.Messages.NewToolRunner(tools, anthropic.BetaToolRunnerParams{BetaMessageNewParams: params, MaxIterations: 5})
```

The conversion inside the loop is `tool, err := mcp.NewBetaTool(mcpTool, session)`, from the SDK's `mcp` package.